Members of an online chess-coaching club stay logged in for long stretches. The developer received one ID token, the signed token with the user's approved details, when each member logged in with a Claude account. His workaround for confirming that access still stands is to force everyone through login again.

Sign in with Claude, a beta feature, offers a better route: the app asks for offline access. With it, the app can get new ID tokens later, for example to check that the user's access hasn't ended.

A sign-in that includes offline access creates a sign-in connection. Either side can end that connection, the developer or the user, so the coaching app should expect that a member may have ended theirs.